# SharedArrayBuffer and the Zoom Meeting SDK for Web

SharedArrayBuffer, abbreviated SAB, is a web API that gives JavaScript shared memory. It significantly improves performance for features built on WebAssembly, and Zoom relies on it to power advanced features. The partner-built Zoom plugin in Anthropic's knowledge-work-plugins GitHub repository includes a Meeting SDK Web reference on the API.

## What depends on it

According to that reference, six features require SharedArrayBuffer:

- sending 720p (HD) video
- 1080p video for webinar attendees
- gallery view with up to 25 videos
- virtual backgrounds
- background noise suppression
- sharing tab audio in Chrome and Edge

## What happens in its absence

Basic meeting functionality and WebRTC do not need SharedArrayBuffer, so the SDK still runs without it. The experience is reduced, however. Video stays at standard definition, gallery view may show fewer participants, virtual backgrounds are unavailable, and some performance features are degraded.

## How it is switched on

SharedArrayBuffer requires cross-origin isolation. The reference lists five ways to enable it, each suited to a different situation. Cross-Origin Isolation headers are best for production. Credentialless headers suit production sites that carry third-party content. Document-Isolation-Policy fits Chrome/Edge 137+ with iframes. Service workers serve GitHub Pages and static hosts, and Chrome Origin Trials are meant for testing only.

The first three methods need custom HTTP headers, while service workers and Origin Trials do not. Four of the five are permanent; Origin Trials alone is temporary.